`description` is a field that version 0.3.333 of the Claude Agent SDK for TypeScript added to `tool_progress` heartbeat messages. It appears for calls to four tools: Bash, PowerShell, Agent and Monitor. Its purpose is to let a host that connects in the middle of a call say what is running.